**A screenshot that used to be accepted is now rejected**

After a tool upgrade, a Claude API computer use loop may find that a full-size capture sent as a `tool_result` is refused. Earlier computer tool versions quietly shrank a screenshot beyond the model's long-edge or visual-token limit, as happens with ordinary images. The fix suits old and new versions alike: shrink the capture to fit before returning it, then convert click positions back to screen pixels. Rejection instead of resizing is the behavior of `computer_toolset_20260801` and, for browser use, `browser_toolset_20260801`.